# How to Switch an Existing Agent to `always_ask` (Claude Managed Agents, Amazon Bedrock beta)

Use this procedure when an agent already runs on Claude Managed Agents for Amazon Bedrock, which is in beta, and a person now has to approve a toolset's calls. The permission policy `{"type": "always_ask"}` makes each call wait for approval. A toolset carries a policy in `default_config.permission_policy`, and its `configs` entries carry policies for single tools. A coordinator is an agent of the `coordinator` multiagent type, which lists other agents.

An update replaces the agent's `tools`. In steps 1 and 2, include everything from `tools` that should remain. Omitting an entry that disables a tool can leave that tool enabled.

1. **Read, then update.** Fetch the agent. Send an update that sets `{"type": "always_ask"}` on the toolset and on every entry showing a different policy.
2. **Verify.** Read the agent again. Where an entry still shows a different policy, send another update with `{"type": "always_ask"}` on that entry.
3. **Repoint any coordinator.** If a coordinator lists this agent, update the coordinator so that it names the new version. Its new sessions don't get the change before that. Send the coordinator's full list of agents, and keep the `version` on the other entries.
4. **Inspect how sessions start.** New sessions that name an older version of the agent, or that override the agent's tools, are not affected by the update.
5. **Replace running sessions.** Existing sessions never receive the update. Archive each one that belongs to this agent or to a coordinator listing it, and start a new session in its place.